**One field name, two kinds of ID**

A lookup in a bike-share operator's admin tool breaks oddly. The tool takes `slack_channel_id` from one response, passes it as the query parameter of the same name, and gets `400`.

In the Claude Tag API (beta, Claude Enterprise organizations only), `slack_channel_id` and `slack_workspace_id` each mean two things depending on location:

- **Query parameter:** Slack's own ID.
- **Request body or response:** the `id` that this API issues, starting with `slch_` for a channel or `slws_` for a workspace.

The tool put an `slch_` value where Slack's own ID belongs. In a body or response, Slack's own IDs always sit under `slack`, as `slack.channel_id` and `slack.workspace_id`. The fix is to feed `slack.channel_id` into the query parameter and keep the `slch_` value for `slack_channel_id` in request bodies.